**Q: We already have a design doc, and the feature ships behind a flag. My understanding is that the project-artifact page links out to the doc rather than taking its place. Have I got that right, and where does the flag show up?**

You have it right. The project-artifact skill tells Claude to summarize a design doc or spec and link to it, not replace it. If the doc is itself a `claude.ai/code/artifact/...` page, Claude reads it with WebFetch. As for the flag, when a change ships behind a build flag, Claude finds it in the repo's feature-flag system and puts it in the status banner of the page.